**Complete manifests and preserved frontmatter (MCP Skills extension)**

A server's manifest, under the MCP Skills extension (`io.modelcontextprotocol/skills`), lists a skill's files with their sizes and digests. Servers MUST publish it complete and compute it from the bytes they actually serve. They MUST also preserve all frontmatter fields of the skill. The stated exception applies when a skill's resources are declared `"dynamic"`, the value used for generated content without stable digests.